A fourth-grade math teacher hands out worksheets and a student asks about a diagram and an extension question that her plan never mentioned. The tier-to-plan direction of check O6 (artifact alignment) in Anthropic's `k12-lesson-differentiation` skill guards against that surprise. For each tier document, meaning each leveled worksheet, Claude is told to list every printed task: each problem, the extension and its printed sub-parts, anything on one tier only, the exit ticket, "If you finish early" and "Reflect." Each must show up in that tier's **Worksheet tasks** line in the plan with its scaffold (its support) named, as in "P1 (tape diagram + sentence support)" instead of just "P1". A printed task the plan never names fails. So does a named scaffold the worksheet lacks, or a task or organizer that no tier document prints.